An administrator at a real estate agency typed a two-line explanation when accepting a risk in Claude Enterprise and can still read it on screen. The developer's export shows an empty notes column, and a bug report follows.

The export is working as the API allows. The Compliance API Security posture endpoint (`GET /v1/compliance/organizations/{organization_id}/security_posture`) returns no attestation comments, even when the Security posture page displays one. Every `comment` field is `null`, and the top-level `comments_status` is either `not_enabled` or `not_permitted`. The value `not_permitted` means that the key holds neither `read:compliance_user_data` nor `read:org_audit`, while `not_enabled` means that the endpoint does not return comments for the organization.

A `null` comment alongside `not_enabled` therefore says nothing about whether a comment exists. The column should read "not returned" instead of "none", or be removed from the export.